**How to turn one overloaded Claude prompt into a generate-then-revise chain**

Chaining means splitting a large task into smaller subtasks that run in sequence, so that Claude receives several focused requests and is never asked to deal with everything at once. A two-step version, in which Claude generates and then revises, addresses constraint violations in complex prompts, such as an article prompt with many rules about style.

**Step 1: keep the original prompt.** Send it as the first request, including every constraint it already has. There is no need to strip the rules out.

**Step 2: treat the response as a draft.** Expect it to be imperfect. Some constraints may be broken, and the design allows for that.

**Step 3: write down what needs fixing.** For a technical article, the list might cover places where the text identifies its author as an AI, any emojis, and passages of cringey writing.

**Step 4: send a second request.** Include the draft and ask Claude to revise it. Make the instructions specific and focused by naming each problem and the action to take, such as removing the emojis or rewriting awkward passages as a technical writer would.

**Step 5: use the revised text as the output.** The result of the second request is what the application carries forward.

The method works because of how the second request is framed. The first prompt asked for an article and for compliance with many rules simultaneously, while the follow-up gives Claude a clear and focused task of improvement. That remains true even when the first response fell short of several requirements.